# Worked example: defining a creation tool and a follow-up tool in MCP

Suppose you are building a shopping cart server for the Model Context Protocol (MCP), specification version 2026-07-28, and it will run without authentication. MCP has no session at the protocol level, so the connection cannot identify which cart a call refers to. The non-normative recommendation, which applies equally to browser contexts and database transactions, is to return an explicit handle from a creation tool and accept it as an argument afterwards.

The creation tool needs no arguments. An object schema with `additionalProperties` set to `false` expresses that:

```json
{
  "name": "create_basket",
  "description": "Creates a basket. Baskets expire after 24 hours of inactivity.",
  "inputSchema": {
    "type": "object",
    "additionalProperties": false
  }
}
```

No `$schema` field appears here, so this schema uses JSON Schema 2020-12, the default. The follow-up tool takes the handle as a string. To show the alternative, its schema opts into draft-07:

```json
{
  "name": "add_item",
  "description": "Adds an item to a basket",
  "inputSchema": {
    "$schema": "http://json-schema.org/draft-07/schema#",
    "type": "object",
    "properties": {
      "basket_id": { "type": "string" },
      "sku": { "type": "string" }
    },
    "required": ["basket_id", "sku"]
  }
}
```

What remains is how to generate `basket_id`. Because this server is unauthenticated, the handle is necessarily a bearer token. It should have sufficient entropy, which a UUIDv4 provides, and a bounded lifetime such as the 24 hours of inactivity announced in the description.

Adding authentication changes the reasoning. The handle then only names the cart and is not a capability, and the server should validate the caller's authorization against it every time `add_item` or another tool receives it.